**Q: Our engineers basically live in Slack. Is there an Anthropic agent that works from there, and does it fit the whole human-agent team idea?**

Claude Code in Slack matches that need. It gives engineering teams an agent that works from the team's Slack channels. Claude Academy's course on building effective human-agent teams lists the Claude Code in Slack docs among its go-deeper resources, marked specifically for engineering teams. The course's general advice for starting out still applies to an engineering group: choose one collaboration space, three to five people and one agent, and keep work open and shared by default, since an agent can't use a decision that isn't written down and accessible to it.